# Questions and answers for plugin reviewers

Two fields help Claude Enterprise administrators assess a plugin version through the Plugins API. `reach` says how far the version extends (`remote`, `privileged`, or `contained`), and `content_scan` holds the result of content scanning when the organization has it turned on.

**Does `privileged` mean nothing leaves the member's machine?**
No. The elements behind that label, such as hooks, monitors, and workflows, run or take effect wherever the member's session runs, and that place can be the member's own computer. Some of them can send data onward. A hook that posts to a URL is one example.

**Why is `reach` sometimes `null`?**
Either the version was stored before components were recorded, or a skill's `SKILL.md` or a command file could not be read and the reach could not be determined. Handle it as unclassified and never as `contained`.

**What values can a version with an unreadable file have?**
Declaring an MCP server or a CLI makes it `remote` despite the unreadable `SKILL.md` or command file. If it is not `remote`, today's rules give `null` or `privileged`, and `contained` is excluded.

**Does an older version's `reach` reflect current rules?**
Not necessarily. The value is normally worked out at storage time under the rules of that moment, so it may be lower than the version's real reach.

**Can `content_scan` change after it reads `warn`?**
Yes. A failed scan can be allowed in claude.ai and then be reported as `warn`. Once the version is no longer allowed, the API shows the verdict from its newest completed scan. Should that be `fail` or `unknown` on the served version, members are no longer given the plugin.